Agent-driven polling and servers that exist only to poll other services were two unattractive ways to put a workflow system behind the Model Context Protocol (MCP). A third route has the implementer map the system's existing APIs to tasks, the primitive that lets a requestor query a request's state and fetch its result later, with no new infrastructure for state management, persistence or monitoring. SEP-1686 (Tasks), dated 2025-10-20, set out this route; it records the experimental tasks feature of the `2025-11-25` specification.